Halfway through a refactor, Noor reaches the delicate part and wants Claude to start asking before each change. Her habit has been to quit and relaunch with different options.

The Claude Code CLI can change a running session's permission mode, the setting that controls what Claude does without asking. Pressing `Shift+Tab` cycles through the modes. Noor's session is in `auto`, so the first press switches to `default`, which is Manual mode and the one she wants. From there the cycle runs `default` → `acceptEdits`, then `plan` where available.

One more press gives her `acceptEdits`, which lets file edits through without prompts, and another reaches `plan`, for exploring before changing anything. `plan` is skipped in sessions where `/plan` opens a sidebar, so it won't always turn up. The status bar shows the active mode after each press.